Photographers using a library-organizing agent on the Claude API click "tidy my shoot" and then face a frozen-looking panel while the agent calls tools to scan folders, find duplicates and propose albums. The developer looked at the `display` field on the thinking configuration, which can stream short progress notes between tool calls, but only some models write those notes.

The application can fill the same gap on its own with a status line naming the current tool. When the agent calls the duplicate finder, the panel reads "Finding duplicates"; when it moves to the album tool, the line changes. This works from the application's side, as an alternative to relying on what `display` streams. It mainly affects how long the wait feels, so the developer measures the time until the photographer first sees anything, keeps time to finish beside it, and runs the quality eval.